Screenshots are how an IT developer at a university press currently compares Claude configurations across departments, and a new team lead keeps asking who belongs to which group. The press has a Claude Enterprise tenant: one parent organization with linked claude.ai organizations and Claude Console organizations beneath it.

The Compliance API replaces the screenshots. It enumerates linked organizations, members, roles, and directory groups, and it reads each organization's effective settings, meaning the settings in force there. These endpoints sit under `/v1/compliance/*` and require a Compliance Access Key with the relevant scope, sent as `x-api-key` together with the `anthropic-version` header. When the key covers the parent organization, the directory endpoints (organizations, users, roles, and groups) return data from every linked organization of either kind. This coverage is for Claude Enterprise organizations; a standalone Claude Console organization is not part of such a tenant.